JSON Schema is a data validation specification that is widely used and has been around for years. It is not specific to AI or to tool calling. Developers meet it in the Claude API because a tool's arguments are described to Claude in this format. The AI community adopted JSON Schema for two practical reasons: it offers a convenient way to describe function parameters, and it can validate data.